**My cleanup script "deleted" a plugin, but it's still listed**

*Hello! I was tidying our library marketplace in Claude Enterprise with the Plugins API. The script doesn't check statuses, and one plugin survived. The log shows `400 cmek_key_disabled` on the delete. Will it disappear later?*

The delete did not happen. When your organization's customer-managed encryption key is unavailable, deleting a plugin in the library marketplace can return `400 cmek_key_disabled`, and the plugin then stays in place. Before such a plugin can go, its skills must be withdrawn from claude.ai, and that withdrawal needs the key.

Once the key is restored, the block clears and you can send the request again:

```
DELETE /v1/organizations/plugins/{plugin_id}
```

Add a status check to the script as well. The delete can also return `503` while the key is unavailable.